**Telling Claude about its own defaults**

One way to get variety across repeated generations is to describe the repetition to the model directly. A system prompt can inform Claude that it leans toward "on distribution" outputs and keeps landing on common picks, Space Grotesk being one named example. The prompt can then request changes in fonts and aesthetics, alternation between dark and light themes, and surprising decisions that suit the context. Anthropic uses this approach in `<frontend_aesthetics>`, its sample snippet for frontend design with models such as Claude Opus 4.6 and Claude Opus 4.5.